Was it the model, the system prompt, the tools, or the message history? After an unexpected prompt cache miss on the Claude API, those are the four areas in which the platform can pinpoint a difference between two consecutive requests. A timestamp interpolated into the system prompt belongs to the second area, a reordered tool to the third, and an edited earlier message to the fourth. To have the API tell you which one applies, send the previous response's `id` with your next request through cache diagnostics.